**Q: I assumed model refusals would count as API errors in our Claude Code telemetry, but my `api_error` dashboard shows none. Are they just not tracked?**

They're tracked, but under their own event. When an API request returns `stop_reason: "refusal"`, Claude Code logs the OpenTelemetry event `claude_code.api_refusal`, whose `event.name` is `"api_refusal"`.

Your dashboard misses them because a refusal isn't an HTTP error. It comes back on a successful response stream, so `claude_code.api_error`, the event for failed API requests, doesn't fire. To see refusals next to failures, add a query for `claude_code.api_refusal` alongside the one you already have for `claude_code.api_error`.